The `/content` path under a plugin version, in full `GET /v1/organizations/plugins/{plugin_id}/versions/{version}/content`, delivers that version's files in the Claude Enterprise Plugins API. The body is the stored `.zip` archive, sent with `Content-Type: application/zip`. An Enterprise Admin API key with `read:plugins` is required. This path does not take `latest` as `{version}`; it needs a real version ID. Get one from the plugin's `served_version_id` or `latest_version_id` field, or call `GET /v1/organizations/plugins/{plugin_id}/versions/latest` and use the ID that it returns.